**What Claude Desktop on 3P withholds when a launcher starts Claude Code**

Once an organization's corporate launcher starts Claude Code, Claude Desktop on 3P stops handing over two things: the inference credential and `inferenceCustomHeaders`. The provider and endpoint configured in Claude Desktop still apply to Code sessions. Authentication becomes the launcher's job, done by setting a credential in the environment that Claude Code runs in, such as the provider's own credential variable or, for a gateway, `ANTHROPIC_AUTH_TOKEN`. For the endpoint, the launcher forwards the value that it received or substitutes the gateway's address in `ANTHROPIC_BASE_URL`.